**Terminal panel tools** is a Claude for Government setting under Integrations that release 2026.10.07.1 added. It lets Claude run commands in the Terminal panel of Claude Desktop's Code tab, and it lets Claude open, list or stop that panel's tabs. The setting is on by default. It is off while Shell commands is off.